`ConfigChange`, the Claude Code hook event for configuration files that change during a session, doesn't run for several kinds of managed policy update. It is skipped when server-managed settings arrive or refresh, and when macOS managed preferences or Windows registry policy are updated. On WSL with `wslInheritsWindowsSettings`, it is also skipped for a changed Windows-side managed settings file, because that change takes effect when Claude Code picks it up on its policy poll.